Anthropic's board-minutes skill, part of the corporate-legal plugin, opens its statement of purpose with the sentence "Board minutes are a legal record." It holds that minutes need to be accurate, complete and in a format that will hold up under scrutiny, and it gives three examples of that scrutiny: a financing due diligence review, a regulatory inquiry and an M&A data room. The skill drafts in the user's house format with the stated aim that the user spends time reviewing and correcting, not formatting and re-typing.